**Decision guide: which route to Claude for an AWS customer?**

An AWS customer can build on Claude models through the Claude Platform on AWS or through Claude on Amazon Bedrock. Both are available, and they differ in who operates the service and in which features each offers. The questions below follow Anthropic's guidance from May 11, 2026.

**Does the company have strict regional data residency requirements?**
If so, Anthropic describes Claude on Amazon Bedrock as a good fit. Bedrock keeps AWS as the data processor and operates within the AWS boundary.

**Must data be processed exclusively within AWS's infrastructure?**
This need also points to Claude on Amazon Bedrock. The Claude Platform on AWS works differently, since Anthropic operates it and its data is processed outside the AWS boundary.

**Does the company want the full Claude Platform experience?**
Anthropic presents the Claude Platform on AWS as a good option in this case, because it offers all native Claude API features from day one.

**Which capabilities does the project call for?**
Customers of the Claude Platform on AWS can use Claude Managed Agents to deploy agents at scale. Code execution, skills and the advisor strategy are among the tools they can build with. A team planning to run agents through Claude Managed Agents and give them skills, for instance, would find both on the Claude Platform on AWS.